Gathering an agent's final deliverables in a single folder on a self-hosted Claude Managed Agents sandbox (beta) starts with the system prompt: state the full path of the directory there. The worker's file tools must be able to write to it. A path within the working directory qualifies, so `/workspace/outputs` suits a worker whose working directory is `/workspace`. A path elsewhere is possible only with an SDK worker, and you have to add it to `allowed_roots`, called `allowedRoots` in TypeScript and `AllowedRoots` in Go.